A hardware startup is building a Python tool that tracks competing battery technologies by searching the web over long sessions. The engineer wants stale reasoning and stale search results trimmed automatically, with one call.

The Python SDK does this through context editing (beta), which clears content on the server before Claude receives the prompt. The request uses `client.beta.messages.create`, passes the beta in `betas`, and lists thinking block clearing ahead of tool result clearing, as the API requires:

```python
response = client.beta.messages.create(
    model="claude-opus-5-6",
    max_tokens=16000,
    messages=[{"role": "user", "content": "Search for recent solid-state battery news."}],
    tools=[{"type": "web_search_20250305", "name": "web_search", "max_uses": 5}],
    betas=["context-management-2025-06-27"],
    context_management={
        "edits": [
            {
                "type": "clear_thinking_20251015",
                "keep": {"type": "thinking_turns", "value": 2},
            },
            {
                "type": "clear_tool_uses_20250919",
                "trigger": {"type": "input_tokens", "value": 50000},
                "keep": {"type": "tool_uses", "value": 5},
            },
        ]
    },
)
```

Thinking survives for the last two assistant turns. Tool clearing begins once the prompt passes 50,000 input tokens and leaves the five newest tool uses.